Newest version, fixed version, or adjusted configuration: those are the three ways to attach an agent to a session in the Claude Managed Agents beta. Getting whichever version is latest takes only the agent's ID as a string. Controlling exactly which version runs calls for a pinned-version object, marked `type: "agent"`. Altering settings such as the model for one session requires an overrides object, marked `type: "agent_with_overrides"`. All three values go in the same place, the `agent` parameter of the session create request, which the C# and Go SDKs spell `Agent`.